An event planner has edited her Claude-made Home Screen agenda several times, and each change appeared without her doing anything. Today she asked for it to pull from an outside website, and it now shows the word "Update" instead.

This is expected for custom widgets in Claude for iOS, which are in beta on the Pro, Max, and Ultra plans. A new version of a widget usually installs by itself. There are two exceptions: when the new version needs more access, and when it changes a widget that gets its content from a scheduled task or a chat. In either case the widget shows "Update."

Her change falls under the first exception, since the website is new access. She taps "Update" on the widget, then taps "Allow" or "Update" in the Claude app.